Kwame, a consultant modernizing a client's invoicing system, already heard the client's ruling on one rule by phone. He would rather not click through a question for it. He also wonders what would happen in an unattended run with nobody to ask.

The `modernize-review` command of the code-modernization plugin for Claude Code accepts verdicts typed in the request itself, for example:

```
RULE-004 wrong: it truncates on purpose
```

Such verdicts are recorded as given, and no pop-up appears for those rules. The unattended case is different. In a headless run, where the AskUserQuestion tool that shows the pop-up is missing and no verdicts were typed, the command tells Claude not to guess. It is to leave every rule unreviewed and say so.